Repeating a prompt across loop passes requires remembering the prompt, the current count and the stopping rules. The ralph-loop plugin for Claude Code records the count in `iteration`, the limit in `max_iterations`, the completion phrase in `completion_promise` and the start time in `started_at`, all as frontmatter fields. The text under the frontmatter, such as "Fix all the linting errors in the project.", is the prompt handed back to Claude each time around. All of this state sits in one file, `.claude/ralph-loop.local.md`.